**Two `schema_enforcement_failed` results in a row**

`schema_enforcement_failed` signals, on Claude models later than Claude 5.5, that a structured outputs response didn't match its JSON schema. If the resent request ends the same way, compare the prompt with the schema and confirm that both ask for the same keys and values. When they agree, log the request or hand it to a person, and don't drop it. Another attempt might not help, because the input may lack a value that the schema requires or may be a case that the schema can't express.